`settings_not_in_effect` is a value of the optional `tag` field on `SDKInformationalMessage` in the TypeScript Agent SDK, available in v0.3.330 or later. A warning with this tag means that some settings didn't load or were skipped. They may have come from the application itself or from a user, project or local file. The message's `content` gives the steps to follow. Not every invalid value triggers this warning.

```typescript
if (
  message.type === "system" &&
  message.subtype === "informational" &&
  message.tag === "settings_not_in_effect"
) {
  console.log(message.content);
}
```